To stop users from staring at a silent screen, the maker of a genealogy research agent once added a rule to its prompt: "After every 3 tool calls, summarize progress". The agent has now moved to Claude Sonnet 5, and the developer is deciding which old rules still earn their place.

That rule is a good candidate for deletion. Across long agentic traces, meaning extended runs with many steps and tool calls, Claude Sonnet 5 keeps the user informed with regular updates of higher quality. Scaffolding built to force interim status messages is worth removing as an experiment. The developer can drop the line, run several long family-tree searches and read the messages that appear. Should their length or content turn out wrong for the product, the next step is to describe the desired updates in the prompt and include examples.